`ZoomSDKRawDataMemoryModeHeap` is the raw data memory mode that the Zoom plugin's `meeting-sdk/linux` skill recommends always using with the Zoom Meeting SDK for Linux. Heap mode avoids stack overflow when frames are large. The value is assigned to three fields of `init_params.rawdataOpts`, one each for video, share and audio data: `videoRawDataMemoryMode`, `shareRawDataMemoryMode` and `audioRawDataMemoryMode`.

```cpp
init_params.rawdataOpts.videoRawDataMemoryMode = ZoomSDKRawDataMemoryModeHeap;
init_params.rawdataOpts.shareRawDataMemoryMode = ZoomSDKRawDataMemoryModeHeap;
init_params.rawdataOpts.audioRawDataMemoryMode = ZoomSDKRawDataMemoryModeHeap;
```